A developer reading the Anthropic Ruby SDK for the first time opens `lib/anthropic/bedrock.rb` expecting the client's implementation and doesn't find it there. Files like this one are alias shims: files at the top of `lib/anthropic/` that provide a short public name for code living elsewhere. The hand-written features themselves sit in `Anthropic::Helpers::*`, under `lib/anthropic/helpers/**`.

`streaming.rb` provides `Anthropic::Streaming`, and `bedrock.rb` provides `Anthropic::BedrockClient`. The other shims are `vertex.rb`, `aws.rb`, `bedrock_mantle.rb`, `google_cloud.rb`, `foundry.rb`, `input_schema.rb` and `mcp.rb`.

If the developer later adds a public helper of his own, the repository's CLAUDE.md lists what comes with it: a shim, its rbi/rbs signatures (Sorbet in `rbi/`, RBS in `sig/`), and a mention in `helpers.md`.